Aisha is writing a hook that should post a note into its own Claude Code session, and she has been searching the file system by hand for the address to send it to.

No searching is needed. Each session's inbox socket, the endpoint where cross-session messaging delivers messages, has its path published in two places. For a manual look, `/status` shows it in the `Peer address` row, prefixed with `uds:`. For automation, Claude Code exports it to hooks and Bash commands as an environment variable:

```bash
echo "$CLAUDE_CODE_MESSAGING_SOCKET"
```

In a session that starts with messaging on, Claude Code exports `CLAUDE_CODE_MESSAGING_SOCKET` before any hook runs, so even a `SessionStart` hook can read it. Messaging requires Claude Code v2.1.224 or later on macOS and Linux, including WSL 2, and v2.1.234 or later on native Windows.